**Q: Does `/loop` let Claude set its own pace on Vertex, or do I lose that mode there?**

You keep it. Claude Code 2.1.248 changed the `/loop` command so that two of its behaviors are always available. The first is self-paced dynamic mode, which is the one you're asking about. The second is the no-prompt autonomous default, meaning the autonomous behavior used when `/loop` is given no prompt. "Always available" explicitly includes sessions on Bedrock, Vertex and Foundry, so from that version on both behaviors work on Vertex as well as on those other two providers.